Priya, a freelance event planner, is writing a short guide for her two assistants on building guest-list apps from Claude. She wants the guide to state exactly which operations the plugin offers, with the names spelled correctly.

The Replit plugin's listing in the Claude marketplace names five tools:

```
create_app_from_prompt
resolve_app_by_name
update_app_using_prompt
ask_question
import-claude-design-from-url
```

Spelling needs care, because four of the names use underscores while `import-claude-design-from-url` uses hyphens. The tools belong to Replit's MCP server, which Replit describes as letting users create, update, and manage full-stack web and mobile applications from Claude using natural language, and as letting them ask Replit Agent questions about their project. Priya copies the five names into her guide as the listing prints them and places that description above them.